**Session budget: set at creation or not at all**

The session budget is how a developer limits what a Claude Managed Agents (beta) session costs. It matters for async tools, the setting that lets an agent keep working while tools run, because that setting can add runtime and token costs. The budget goes in the same request that creates the session and sets `async_tools`; an existing session can't be given one. Its amount is in cents, so "500" means $5.